**We ran our TypeScript MCP server on several nodes. When a client tried to resume its session on another node, it failed. Did we miss an API?**

You didn't, at least as of March 2026. SEP-2567, the Model Context Protocol proposal created on 2026-03-11, noted that the reference MCP TypeScript SDK had no public API for reconstructing a session on a different node. Multi-node deployments therefore could not honor resumption even when a client attempted it. The proposal cited a March 2026 issue (modelcontextprotocol/typescript-sdk#1658) reporting that `StreamableHTTPServerTransport` stored session state in private instance fields, with no API to rehydrate that state from external storage. This server-side gap was one of the reasons SEP-2567 gave for removing sessions from MCP.